Retries count as billable requests under Resumable Messages, the beta feature that lets a Claude turn pause and resume across several API requests. The billing unit is the served request: whenever the API serves a request belonging to the turn, it charges for it, whether that request is the first one, a resuming request that continues after a pause, or a retry of an earlier attempt. A cost total for the turn therefore has to include the retried requests that the API served.